Runway Agent and Runway Ads are two of Runway's core products, and both use Claude as their reasoning layer. They run on a system that draws on the expertise of Runway's creative experts to pick the right media model and prompt for every shot. In Runway Agent, Claude's reasoning is combined with that expertise to direct 60+ media models from one conversation. Anthropic's case study on Runway says this takes customers from a brief to a finished creative asset in hours instead of days.